**Q: Fetch history, then subscribe: that's how I've always resumed feeds. Same for a Claude Managed Agents session in Ruby?**

A: Reverse those two steps. The stream delivers only events that occur after it opens, so an event emitted between your history call and a later subscription could be missed by both. Open `stream_events` first and let new events buffer on it while `list` pages through the past. Start consuming the stream only once the history is complete.

```ruby
require "set"

stream = client.beta.sessions.events.stream_events(session.id)

seen_event_ids = Set.new
client.beta.sessions.events.list(session.id).auto_paging_each { |past| seen_event_ids << past.id }

stream.each do |event|
  next if seen_event_ids.include?(event.id)
  seen_event_ids << event.id
  # handle the event
end
```

The ID set skips events already seen in the history. Also answer any tool call in the history marked `ask` that has no confirmation and no result.